A team that has a question about a charge, cannot get access, or needs help with its Google Cloud account while using Claude Models on Google Cloud (Anthropic managed) should take it to Google Cloud. Although Anthropic operates the Claude API behind this offering, account, access, and billing topics are handled on the Google side. The place to go is Google Cloud Support at cloud.google.com/support.